How noisy are an organization's alerts, at what rate do escalations get a response, and how are incidents trending? Those three questions match the analysis that the incident.io connector offers from Claude. In the words of its entry in the Claude marketplace, users can "Analyze incident trends, escalation response rates, and alert noise across your organization."